**Code review: handling a paused compaction in Python**

The change under review uses threshold compaction (beta, Claude Messages API, model `claude-opus-5-6`) with `"pause_after_compaction": True`, so that recent turns can be reinserted after the API's summary. The submitted handler was:

```python
if response.stop_reason == "compaction":
    messages = [
        {"role": "assistant", "content": response.content}
    ] + messages[-3:]
```

**Comment 1: detection.** Testing `stop_reason` misses a case. If the summary was blocked, the stop reason is `"refusal"` and not `"compaction"`. Search `response.content` for a block whose `type` is `"compaction"`.

**Comment 2: empty summaries.** A `compaction` block can arrive with `content` equal to `None`. The submitted code would then throw away history with nothing to replace it. Swap the history only when the block exists and has content; otherwise continue the request with the full list.

**Comment 3: thinking blocks.** The last three messages include an assistant turn that may hold `thinking` or `redacted_thinking` blocks. Remove those, leave text and tool blocks as they are, and discard the turn if it ends up empty.

Suggested revision:

```python
compaction_block = next(
    (block for block in response.content if block.type == "compaction"), None
)

if compaction_block is not None and compaction_block.content is not None:
    preserved_messages = [
        {
            **message,
            "content": [
                block
                for block in message["content"]
                if block.type not in ("thinking", "redacted_thinking")
            ],
        }
        if message["role"] == "assistant"
        else message
        for message in messages[-3:]
    ]
    preserved_messages = [m for m in preserved_messages if m["content"]]
    rebuilt = [
        {"role": "assistant", "content": [compaction_block]}
    ] + preserved_messages
    messages.clear()
    messages.extend(rebuilt)
```

**Comment 4: the reply.** Whenever a block was found, follow up with a second request carrying `context_management={"edits": [{"type": "compact_20260112"}]}`. That request produces the answer for the user.